**Automatic skill hot-reload**

Automatic skill hot-reload was added in Claude Code 2.1.0, released on January 7, 2026. With it, a skill that was created or modified in either of two directories became available immediately, and the session did not have to be restarted. Hot-reload covered both new skills and edits to existing ones in these locations:

```
~/.claude/skills
.claude/skills
```